**I manage Meta and Google accounts. My understanding is that GoMarble in Claude can edit campaigns and move budget, but nothing goes live until I sign off. Is that correct?**

Yes, that matches the plugin's listing in the Claude marketplace. The listing says the GoMarble plugin can cut wasted spend, shift budget, and launch and edit campaigns, and it states that "Changes are proposed first and applied only after you approve them." For launching and editing, it names Meta and Google campaigns specifically, although TikTok, LinkedIn and Microsoft Ads are also among the ad platforms that GoMarble connects. A budget shift, then, comes to you as a proposal and takes effect after your approval.